Four capabilities decided which model would power one mobile app builder: code generation, multi-file reasoning, tool use, and agentic workflows. Anthropic's case study says those strengths led Vibecode to Claude. The requirements behind the decision were reliable output of clean React Native code (React Native being a mobile app framework), handling of complex backend systems, orchestration of projects spanning many files, and consistent behavior on mobile devices throughout.